In staging, a patent-drawing review tool on Claude Opus 5.5 runs fine. In production, the identical thinking configuration is refused as an unknown `display` value. The setting in question is this request fragment:

```json
{
  "thinking": { "display": "updates" }
}
```

The difference is the beta. `"updates"` is accepted for `thinking.display` only with `thinking-display-updates-2026-08-18`, and production wasn't sending it. The developer adds the value in the way that the platform in use expects betas to be passed.

The option is in beta on the Claude API, Claude Platform on AWS, Amazon Bedrock, Vertex AI and Microsoft Foundry. It covers Claude Opus 5.5, Opus 5.6, Sonnet 5.5 (with adaptive thinking), Sonnet 5.6, Fable 5, Fable 5.1, Fable 5.2, Mythos 5.1 and Mythos 5.2.